**Q: What's inside `status` on an External Storage item in Terraform?**

In the Anthropic Terraform provider's `anthropic_beta_external_storages` data source, `status` is a set of nested read-only attributes, not a single string. It has four nested blocks: `active`, `available`, `draining` and `pending_configuration`.

You reach their contents by path, for example `status.active.healthy` or `status.draining.removal_started`. The `active`, `available` and `draining` blocks each contain `healthy` and `last_checked_at`, which describe the bucket's latest recorded check. `healthy` can stay `true` after the bucket stops working, so don't use it for monitoring. Only `draining` adds `removal_started`, and the schema lists no attributes under `pending_configuration`.